**Editing a Claude Sonnet 5.5 conversation when `drop_block` is unavailable**

An application that has to change an earlier turn can remove the `thinking` blocks starting at the edited turn and continuing to the end; one that has no such need can simply append and never edit. These are the two options on the Claude API when Claude Sonnet 5.5 uses the thinking type `"between_tools"`, where `drop_block` cannot be selected. To find blocks whose preceding conversation no longer matches, send just the beta header: if the request succeeds, they appear as `thinking_mismatch_allowed` entries.